Keeping server metrics flowing to Prometheus needs attention before you turn on the egress gateway for self-hosted Claude Managed Agents on Kubernetes, since the server chart's upgrade brings a network policy that shuts metrics port 9464 on the server pods. The fix depends on one choice. Operators who set `egressGateway.ownAPIPortPolicy: true` admit the scraper on 9464 through policies of their own. Everyone else names Prometheus's namespace in `cma-server-values.yaml`, under `server.telemetry.prometheus.scraper.namespace`.